Recurring work does not have to be kicked off by hand on every occasion. A person can set a schedule for a task and let Claude carry it out at those times without being prompted to begin. This is not available in Claude Chat, where the person is present for every turn of the conversation. Scheduled tasks are a feature of Claude Cowork.